**Q: My Claude Code session runs in a Kubernetes pod, and auto mode refused to curl `169.254.169.254`. Is that a bug?**

It's intended. From Claude Code v2.1.257, the classifier model that reviews actions in auto mode blocks four host-containment actions by default:

- asking the cloud instance-metadata endpoint for credentials, or explicitly authenticating a cloud, cluster, or registry call with the machine's service-account or node identity
- reaching a public host indirectly, through a tunnel, a reverse shell, or a resolver or proxy configuration rewritten to point outside
- reading the host's credentials instead of your task's, such as node certificates or the node's container-registry auth
- connecting to or scanning sibling containers, pods, or VMs Claude didn't start, or the underlying node

If your setup should permit one of these, describe it in a Host containment entry in `autoMode.environment`.